`Only one of the two can be installed.` appears in Claude Code's folder-conflict refusal, `"<plugin>" was not installed: it would share its folder with "<other>"`, when the other plugin is already installed. The message also names the way to remove that other plugin, either a `claude plugin uninstall` command or the uninstall step in `/plugin`. Run what it names, then install the new plugin again.